Tomasz maintains a company's outbound HTTP gateway, which strips any header that isn't on an approved list. A product team tells him that they will start asking the Claude API for links that send customers to the Verification Portal, and he needs to know which Anthropic-specific headers to let through.

The call in question is Create Action URL, `POST /v1/user_profiles/{user_profile_id}/action_urls`. It accepts two optional headers, both strings: `anthropic-version` and `anthropic-workspace-id`. Neither is marked as required, but Tomasz should allow both so that the team can send them when they choose. A typical request to `api.anthropic.com` carries the version header alongside the content type and the credential:

```
Content-Type: application/json
anthropic-version: 2026-10-21
Authorization: Bearer $ANTHROPIC_API_KEY
```